The IAM roles granted in a Google Cloud project are one clue to which Claude offering a team is on. Google's own roles for Vertex AI go with the Google-operated Claude on Vertex AI. Grants of `roles/claude.viewer`, `roles/claude.user` or `roles/claude.admin` belong to the Anthropic-operated offering, which is called Claude Models on Google Cloud (Anthropic managed).